Before moving a fishing-charter booking assistant to a new host, its developer wants to settle how the server will prove who it is to the Claude API. She would prefer not to store a secret, but she isn't sure the choice is open to her.

One check decides it: does the host hand her code a signed token saying what the workload is? A service that issues such tokens is an identity provider, and GitHub Actions, AWS, Google Cloud, and Kubernetes all qualify.

If the answer is yes, Workload Identity Federation (WIF) fits. Her code gets short-lived tokens, acts as a service account (a named identity that isn't a person), and leaves her no key to create, copy, or rotate. An organization admin sets WIF up in the Claude Console.

If the host issues no such token, she uses a Developer API key.